**"Tokens remaining" lines after every tool call and Claude Sonnet 5.5**

Appending a line about remaining tokens or budget after each tool result puts new text in the position Claude Sonnet 5.5 can associate with prompt injection, and it does so on every call. Where users are able to send messages partway through a turn, leave such a line out. The platform's own feature with a comparable countdown, task budgets (in beta), has not been observed triggering this reaction, though a session that shows the misread with a task budget active is worth trying again without one.